# Five wrong assumptions about organization webhooks

Developers bring habits from other webhook systems to organization webhooks, the Claude API beta that sends events about an organization to URLs registered under `/v1/organizations/webhooks`. These five cause trouble.

**"A missing header will come back as a bad request."** Leaving out `anthropic-beta: webhooks-2026-10-07` produces a `404`, not a `400`. Every request needs the header. The SDK and the CLI add it, so check for it first in hand-written HTTP calls.

**"We can register an endpoint for every service we run."** An organization may have 32 organization webhook endpoints at most. The request that would create a 33rd is rejected with a `400`.

**"Our own key covers the entire endpoint record."** When the default workspace uses a customer-managed encryption key, Anthropic applies it to three values: `name`, `description`, and the signing secret. The `url` and the remaining fields are not encrypted with your key.

**"The API response will show which key is in use."** It won't. An endpoint has no field that reports whether a value is under Anthropic's key or yours.

**"Events queue up while our key is unavailable."** If Anthropic can't use the customer-managed key, it drops the events it can't deliver to endpoints that depend on that key, and it doesn't send them afterward. Those endpoints remain enabled, and deliveries start again when the key is usable, at which point you catch up by checking the resources behind your events. Deleting the key in your key management service is different: the delivery and request failures become permanent, and you can't create another endpoint.